Nadia, an operations analyst at a property management company, has created her first Zoom app. She opens Zoom's chat to try it and cannot find it anywhere.

The Team Chat troubleshooting guide in the partner-built Zoom plugin for Claude (anthropics/knowledge-work-plugins) covers this under "App not appearing in Team Chat". The cause it gives is that the Team Chat surface is not enabled. Surface is a page under the app's Features settings in Zoom Marketplace, and Team Chat is an option that has to be checked there.

The fix takes four steps:

1. Go to Zoom Marketplace → Your App → Features → Surface.
2. Check **Team Chat**.
3. Configure the Home URL and the Domain Allow List.
4. Save the changes.

Nadia can then look for the app in Team Chat again.